Three requests land on an IT director's desk at a medical group: one team wants Claude in Slack, a marketer wants claude.ai/design, and a researcher wants the beta science product. The group's Claude Enterprise organization has the HIPAA configuration applied, the setting that brings Claude Code (local mode) and Cowork (local mode) under its Business Associate Agreement (BAA) with Anthropic.

The Slack request is for Claude Tag, which is not available while the configuration is applied; no setting turns it on. The other two can be granted. Claude Design (claude.ai/design) and Claude Science, which is in beta, are off until an Owner turns them on in Organization settings. The BAA covers neither product, so the marketer and the researcher must keep protected health information out of them once they have access.